**Q: Missing intercompany agreements: does the claude-for-legal entity audit catch them?**

A: It flags likely gaps, based on what your practice profile records. The entity-compliance skill in Anthropic's corporate-legal plugin reads that profile from `~/.claude/plugins/config/claude-for-legal/corporate-legal/CLAUDE.md`. If intercompany agreements are marked there as partial or no, the health audit (`/corporate-legal:entity-compliance --audit`) flags which entity relationships likely need agreements. The examples that the skill gives are parent-subsidiary services, IP licenses and loans.

In the audit output, the intercompany agreement status taken from the profile appears under the heading POTENTIAL GAPS, next to the foreign qualification question.